A setup checklist for a dance-studio scheduling assistant says, "Deploy the model in Microsoft Foundry and leave everything as it comes." One studio chain finds that the default isn't offered in its Azure subscription at all, and the developer has to rewrite that step for Claude Sonnet 5.6.

The new step has three parts. Deploy Claude Sonnet 5.6, whose Microsoft Foundry ID is `claude-sonnet-5-6`. Use **Custom settings** for the deployment. Then pick a hosting option, the choice that determines where prompts are processed.

The default hosting option is **Hosted on Azure**, and it has two limits that the checklist should spell out. It doesn't support some features, so the developer compares it against what the assistant uses. It also isn't available to every Azure subscription, which explains what the studio chain ran into.